Two copies of every schema live in a brewery's batch-tracking app. One has the numeric ranges that the app validates against. The other is a hand-stripped duplicate for Claude, created after a `maximum` on fermentation days produced an error. The copies keep drifting apart.

That error came from structured outputs, the Claude API feature that constrains replies to a JSON schema. When an unsupported feature reaches the API, the response is a 400 error with details about the problem. Most of the SDK helpers for structured outputs can transform a schema that uses unsupported constraints, so passing the original definition through a helper may remove the need for the duplicate. The word is "most": not every helper does this, so the team should confirm that theirs does. Schema rules and limits also differ in places on Claude 5.5 and earlier models.